A yoga instructor who teaches online wants a list of the classes she saved to the cloud during the first week of March. Her nephew, who set up her Claude tools, looks up how to request it.

He installed the partner-built Zoom plugin from Anthropic's knowledge-work-plugins repository, whose `zoom-mcp` skill documents the tools on Zoom's hosted MCP server for AI agents. The fitting tool is `recordings_list`. Only `userId` is required. It also accepts `from`, `to`, `meeting_id`, `trash`, `trash_type`, `page_size` and `next_page_token`. The skill's quick-start call matches her request:

```text
recordings_list
  userId: "me"
  from: "2026-03-01"
  to: "2026-03-06"
  page_size: 10
```

For this to work, her user OAuth token needs the scope `cloud_recording:read:list_user_recordings`, the permission that lists all cloud recordings for a user.